**Showing rate limit headroom on a status page**

*We have a little internal dashboard written in C#. I'd love a number on it for how many Claude API requests are left. Where would that come from?*

That number arrives in the HTTP response headers, whose names follow the pattern `anthropic-ratelimit-*`. With the Anthropic C# SDK you reach them by routing the call through `client.WithRawResponse`, which returns the HTTP response. Then ask for the header by name:

```csharp
using var response = await client.WithRawResponse.Messages.Create(new MessageCreateParams
{
    Model = "claude-opus-5-6",
    MaxTokens = 1024,
    Messages = [new UserMessageParam { Content = "Hello" }],
});

if (response.TryGetHeaderValues("anthropic-ratelimit-requests-remaining", out var values))
{
    Console.WriteLine(string.Join(", ", values));
}
```

`TryGetHeaderValues` fills the `values` variable, and `string.Join(", ", values)` turns it into one string that your dashboard can display.